**I turned off Chat, tasks and Code all at once in our Claude Desktop 3P config and got a validation warning. Did I break something?**

The warning is the expected response to that combination. In Claude Desktop on third-party (3P), while `desktopHome` is unset and Unified Claude (the experience that combines chats and tasks) is off, a configuration might leave `chatTabEnabled`, `coworkTabEnabled` and `isClaudeCodeForDesktopEnabled` all off. Claude Desktop then ignores the `false` in `coworkTabEnabled` and shows a validation warning. Because `chatTabEnabled` defaults to off, leaving it unset counts toward the three.

This rule belongs to that state only. With Unified Claude on, or with `desktopHome` set to `off`, Claude Desktop ignores `chatTabEnabled` and `coworkTabEnabled` whatever their values.